To seed a demo database, a point-of-sale vendor wants one response holding about 200,000 tokens of fake menu items and orders. On Claude Opus 4.5 the 64K-token limit of the synchronous Messages API stops it well short.

The Message Batches API supports up to 300k output tokens with the beta header `output-300k-2026-03-24`. Support is limited to these models:

- Claude Opus 5.5, Claude Opus 5, Claude Opus 4.8, Claude Opus 4.7 and Claude Opus 4.6
- Claude Sonnet 5.5, Claude Sonnet 5 and Claude Sonnet 4.6
- Claude Haiku 5.5

Claude Opus 4.5 is absent from the list, and so is its recommended replacement, Claude Opus 5.6, whose synchronous max output is 128K tokens. The vendor needs three changes: pick a listed model, submit the job as a batch instead of a synchronous call, and include the header. The feature is in beta.